The `efs_edc_20261119` mark, which records on a Claude API user profile that an end customer is eligible for zero data retention (ZDR), doesn't always come off when ZDR ends. What ends ZDR for that customer is that your company stops sending their requests with it. Afterward, check whether the customer also has Enterprise Frontier Safeguards through you. If they do, leave the mark on the profile. If they don't, you can remove it.